Windsor.ai for Social Media, a connector in the Claude marketplace, connects only a user's social sources. Its listing gives the reason for this limit: "so tools stay on task." Paid advertising falls outside what it covers. For paid ads, the listing directs users to add either Windsor.ai for Paid Media or the main Windsor.ai connector.